Atlassian MCP is a plugin listed in the Claude marketplace. It connects Claude Code to Atlassian Cloud products, and its listing names three of them: Jira, Confluence and Compass. With the connection in place, a developer's workflow is integrated with Atlassian's collaboration tools, and requests to those products are written as natural language commands.